A language-tutoring app begins every student request with the same paragraph: be patient, be encouraging, act as a Spanish teacher. The day's exercise is appended underneath, and the two kinds of text have become tangled in one template.

Claude Managed Agents (beta) separates them. An agent, the saved configuration that sessions reference, has a `system` field for the system prompt, which defines the agent's behavior and persona. The system prompt is distinct from user messages, which should describe the work to be done. In Python:

```python
agent = client.beta.agents.create(
    name="Spanish Tutor",
    model="claude-opus-5-6",
    system="You are a patient, encouraging Spanish teacher.",
)
```

With the persona stored on the agent, a user message carries only the task, such as "Check these ten sentences that use the past tense."